**Q: Sign-in keeps failing when I connect my work Microsoft account to Claude. What should I check?**

Work through these checks for Claude's Microsoft 365 connector:

- Confirm you chose "Work or school account," because such an account can't sign in through "Personal account."
- Confirm your Microsoft 365 license is active.
- Unless you're a Microsoft Entra Global Administrator, ask your admin whether tenant-wide consent has been granted. Without it, authentication shows an error.
- Ask your admin to check organizational policies, since IT may need to approve third-party app access.
- Try a different browser, or disable ad blockers and privacy extensions that might block authentication popups.
- Clear cookies and cache, then try again.